Proving that it trusts AI with its own decisions before asking marketers to do the same is the reason one CTO, Duleepa Wijayawardhana, gave for his company's internal use of Claude. In practice, engineers there turn to Claude first in an incident so that it can search metadata and logs for what broke. Engineering defaults to Claude Code, while Cowork serves internal workflows, reporting and research. The company with this company-wide adoption is Supermetrics, as profiled in an Anthropic case study.